**`Could not compact` in Claude Code**

`Could not compact` is a message Claude Code prints when compacting the conversation did not succeed. Recovery depends on what the message says. If it names a command, run that command. If no command is named, resolve whatever error the message shows and then run `/compact`. This applies in the CLI, the Desktop app and cloud sessions, since all three wrap the same Claude Code CLI.